**`service.name=claude-platform` and Messages API spans**

`claude-platform` is the `service.name` on spans emitted by the Claude API, and filtering on it shows only those. For a Messages API request, the API produces a SERVER span named like the SDK's CLIENT span, such as `anthropic.messages.create`, and parents it there via `traceparent`. Beneath it sit INTERNAL spans: `anthropic.model_request` for each model run, with `gen_ai.usage.*`; `anthropic.tool_use <name>` for each server-tool use, or `anthropic.mcp_tool_use <name>` for the MCP connector; and `anthropic.compaction`, with its own usage, when context compaction ran. These beta spans need a telemetry destination and exist on the Claude API only.